**Q: Rocket Lawyer plugin in Claude: do I have to leave the chat to schedule with an attorney?**

You don't. The Rocket Lawyer listing in the Claude marketplace says you can book time directly with Rocket Lawyer's network of attorneys "without ever leaving the chat." Booking is available whichever of the two routes you began with. One route is describing a legal question or situation to Claude and being matched with an attorney in your jurisdiction. The other is uploading a contract and asking Claude to flag anything that looks risky. A Rocket Lawyer account is required to use the plugin, and it is free to start.